**Keeping a cache hit after the latest breakpoint breaks**

Pruning screenshots, compacting the history or editing a tool definition can each invalidate the most recent cache breakpoint in a Claude computer use session. Losing that one marker need not mean paying full input price for the whole prefix. If other breakpoints sit at slightly earlier recent positions, one of them may still match, and its prefix continues to come from the prompt cache. Anthropic's "Best practices for computer and browser use with Claude" (May 13, 2026) describes this fallback effect as graceful degradation.